The `skills` list in the Claude Messages API `container` parameter can hold several Agent Skills, which suits tasks that cross document types or domains. Good pairings include Excel data analysis with PowerPoint presentation creation, Word report generation with PDF export, and custom domain logic with document generation. Leave out Skills the task won't use, since unused Skills impact performance. This Python value pairs Excel with PowerPoint:

```python
container = {
    "skills": [
        {"type": "anthropic", "skill_id": "xlsx", "version": "latest"},
        {"type": "anthropic", "skill_id": "pptx", "version": "latest"},
    ]
}
```